A regional sales manager has his folder of call transcripts ready and Claude Cowork pointed at it, but the chat bar is empty. He fears that "summarize these calls" will return something vague that product and marketing can't use.

Claude Academy's suggested prompt for this job in Cowork is more specific, and he can paste it as written:

```
Read every transcript in this folder and cluster what customers are saying into themes. For each theme give me the count, the best one-line quote, and which accounts said it. Write the one-page themes brief to the folder for product and marketing.
```

The wording tells Cowork to cover all the transcripts, names the evidence wanted for each theme, limits the brief to one page, identifies its readers, and sends the result back to the same folder.